**My Zoom Meeting SDK app on Windows will run inside a company network with a proxy. Do I need to do anything extra before logging in?**

Possibly. The Windows Meeting SDK authentication guide in the Zoom plugin, a partner-built Claude plugin in Anthropic's knowledge-work-plugins repository, describes an optional step for this case. An app that must work behind corporate proxies registers a network connection handler, and the timing matters: it goes after `InitSDK` has run but before authentication starts. The guide limits the step to two situations, being behind a corporate proxy or needing SSL certificate handling. It says most apps can skip it, so an app in neither situation can go from initializing the SDK straight to creating the auth service.